In the Claude Compliance API's documented example of a Claude Enterprise chat, the user's question is stamped `2026-04-10T08:09:10Z` and the reply `2026-04-10T08:09:11Z`. These two values describe different kinds of events. The first is the moment the user sent the message, while the second is the moment Claude finished generating its answer. Both are stored in one field of the Get chat messages response, the per-message `created_at`.